The wrong spreadsheet went in: a used-car marketplace has just asked Claude to write ads for last year's inventory. The developer kills her terminal session, then realizes that the job was submitted for background processing and her script was only watching it.

A Message Batch that is currently processing is stopped through the cancel endpoint of the Message Batches API, which takes the batch ID. The ID comes back when the batch is created and can also be found by listing batches. With the Python SDK:

```python
import anthropic

client = anthropic.Anthropic()

message_batch = client.messages.batches.cancel(
    "msgbatch_01HkcTjaV5uDC8jWR4ZsDV8d",
)
print(message_batch)
```

The returned batch object has `processing_status` set to `canceling`, because cancellation isn't finalized at once. She can poll the batch until the status becomes `ended`, and it might then contain results for ads processed before the cancellation.